**Getting faster signal when building a skill: one hard task first**

Faster signal than broad testing can give is the benefit Anthropic claims for starting narrow when building a skill for Claude. The author picks one challenging task, keeps iterating until Claude gets it right, and turns the approach that worked into a skill, a method said to draw on Claude's in-context learning. Coverage comes afterward, by adding multiple test cases to the working foundation. Anthropic attributes this pattern to the most effective skill creators in its Complete Guide to Building Skills for Claude.